**I'm new to auto mode in Claude Code. Is there some way to get it to understand my setup without configuring everything by hand? We go through Bedrock, if that matters.**

Run `/auto-mode-setup`, a command added in Claude Code 2.1.304. It is a guided setup that reads your project and your recent sessions and uses them to teach auto mode about your environment.

Going through Bedrock is no obstacle. The 2.1.304 changelog lists the command as also available on Bedrock, Vertex and Foundry, through the Claude apps gateway, and in sessions that have telemetry disabled.